**How to open a preserved-thinking migration for a Claude API application**

Preserved thinking, found on models including Claude Fable 5.2, Claude Mythos 5.2 and Claude Haiku 5.5, means that a replayed `thinking` block must still match the system prompt, tools and messages that came before it. These steps take a project from the first question to a ranked list of fixes.

1. **Check whether there is any work.** Ask if the code alters earlier turns, the top-level `system` prompt or the `tools` list between requests of one conversation, directly or indirectly. If it never does, state that no migration is required and stop.

2. **Write down scope, quality bar and baseline.** These three come first and head the report. Take them from the repository and the request for the work where possible, and ask the project's owner for the rest. The baseline can be marked pending until it has been measured.

3. **Know what a mismatch produces.** With the check enforced, an unmatched block returns a 400 error unless you have chosen `drop_block`; dropping never happens by default. A run under `drop_block` still has a price, because although discarded blocks go unbilled, a model such as Claude Fable 5.2 may spend more output tokens rebuilding that reasoning.

4. **Assign tiers to causes.** Severity runs from tier 0 (not an edit) to tier 4 (stop doing it). Give the tier to the cause, for example "tool set changed mid-conversation", and never to an individual conversation.

5. **Rank the work.** Sort causes by tier, and inside each tier sort by how much reasoning the cause loses. Fix them one at a time and measure each result.